**Splitting an agent's tool definitions into separate files**

*My agent's frontmatter is huge. Can `ant apply` pull tools in from elsewhere? I figured paths only point to other resources.*

Under `tools`, they behave differently. When `ant apply` (the `ant` CLI command that syncs Claude API resources from files) finds a path or glob in an agent's `tools` list, it reads it as naming YAML or JSON files and splices their contents in at that spot. Each file may contain a single tool or a list of them.

```yaml
tools:
  - type: agent_toolset_20260401
  - ./tools/*.json # the tools in these files are inserted here
```

Keep those files in a subdirectory such as `agents/tools/`. The command refuses to insert any file that it would also read as an agent.